**`!fast` at a channel's top level**

Posted at the top level of a Slack channel, `@Claude !fast` applies fast mode (faster output, higher cost per token) to the channel's own session. In Claude Tag, that is the session some channels have for Claude's work outside any thread. Sessions belonging to individual threads stay at whatever speed they had. Claude confirms in a reply beneath your command. Don't send the off command in that reply thread; post `@Claude !fast off` at the top level to end fast mode for the channel's session.